A corporate finance manager keeps getting uneven results from Claude. One reply buries her in figures she didn't need, and the next leaves out the margin she cared about most. Her requests usually name a company and little else.

Claude can reach vast amounts of financial data through multiple sources, so without specific instructions it may return more than needed or miss critical metrics. A financial analysis prompt should carry four things: company tickers, exact metric names, specific time periods and the desired output format.

Her rewritten request includes each one:

```
Retrieve revenue and gross margin for Ford (F) for the last 4 quarters and present the results in a table.
```

Here F is the ticker, revenue and gross margin are the metrics, the last 4 quarters set the period, and the table is the format. Specifications like these save time and improve accuracy.